**Q: I thought Claude Code only ran Opus, Sonnet and Haiku. Someone mentioned "Fable" models, so are those really available?**

They are. Claude Code supports three Fable models alongside the Opus, Sonnet and Haiku ones. A model ID is the exact string you give Claude Code to select a model, and for Fable the IDs are:

- Fable 5.2 is `claude-fable-5-2`.
- Fable 5.1 is `claude-fable-5-1`.
- Fable 5 is `claude-fable-5`.

To start one terminal session on Fable 5.2, run:

```
claude --model claude-fable-5-2
```

The same ID can go in the `ANTHROPIC_MODEL` environment variable if you want a Fable model as your default for terminal sessions.